Four needs signal that an action in a Claude API agent should leave bash and get a tool of its own: gating it, rendering it with custom UI, auditing it, or running it in parallel. Until one of them appears, bash covers a wide range of actions. Beginning with bash and promoting actions to dedicated tools as those needs arise is the rule of thumb for tool surface design.